**Q: The params structs in the Anthropic Go SDK have no field for a parameter I need to pass to the Claude API. Am I stuck forking the library?**

No fork is needed. The Go SDK's types cover the documented API, and its request options let you send parameters beyond that. A request option is a function from the `option` package that you give to `anthropic.NewClient` or add to a single call. Choose by where the undocumented parameter has to go. If it belongs in the URL's query string, use `option.WithQuery()`. If it belongs in a JSON request body, use `option.WithJSONSet()`, which takes a path and a value:

```go
option.WithJSONSet("some.json.path", map[string]string{"my": "object"})
```

Append that option after the params argument of a call such as `client.Messages.New()`.